For Python code that must render PDFs quickly, generate images from them, or replace PyMuPDF, the PDF skill reference in Anthropic's anthropics/skills repository describes one library as an excellent fit for the rendering and image work and as a PyMuPDF substitute. The library gives Python access to PDFium, which is Chromium's PDF library, and its license is listed as Apache/BSD. Its name is pypdfium2.